Writing an app's code involves handling projects, files and dependencies, and eight tools in one Claude marketplace plugin cover that kind of work: `add_dependency`, `apply_patch`, `copy_file`, `create_project`, `delete_file`, `edit_file`, `list_files` and `list_projects`. They belong to Floot, the plugin in which Claude writes code in a Floot project and puts the app online.